A student in a consumer protection clinic asks for help analyzing a case and gets back a document with gaps where he expected an argument. He wonders whether something failed. Nothing did: the `/memo` command in the Claude for Law School Clinics plugin builds a scaffold and leaves the analysis to him. Three markers show what remains. `[RESEARCH NEEDED: ...]` appears where a rule statement is a research gap, not a conclusion; the student runs `/research-start`, the plugin's research roadmap command, and fills it in. `[STUDENT ANALYSIS: ...]` marks the place where the application of law to facts is blank by design, waiting for his reasoning. `[STUDENT CONCLUSION: ...]` marks a conclusion that is likewise left blank on purpose. His job is to replace each bracket with his own work.